**Several runs of my cheaper Claude setup gave different costs. Which figure goes in the write-up for my team?**

Report the mean of the fresh runs, never the favorable end of the spread. The cheapest single pass overstates the saving. In a measured frontier-hard migration, the winner of the eval-driven search read -46% against the same model's high effort setting and -43% against the old-model baseline on fresh-run means. The single cheapest selection pass, from the round in which the winner was picked, read -50% and -48% on those same two comparisons. State the billing basis as well: those percentages came from the eval harness's own token ledger, which can price cached tokens differently from how the Claude API bills them.